For a dating app's profile checker, a developer asks Claude whether each bio is acceptable, then searches the free-text reply for "yes" or "no". The string matching is brittle, and she can't reliably extract which rule was broken.

A binary content moderation prompt solves this by asking for ONLY a JSON object. In Anthropic's Python example for the Claude API, the prompt ends with the text below. It sits inside an f-string, so the braces are doubled:

```python
format_instructions = f"""Respond with ONLY a JSON object, using the format below:
{{
"violation": <Boolean field denoting whether the message should be moderated>,
"categories": [Comma-separated list of violated categories],
"explanation": [Optional. Only include if there is a violation.]
}}
Do not include markdown formatting or code fences in your response."""
```

Here `violation` carries the decision as a Boolean, `categories` names the violated categories, and `explanation` is requested only when a violation exists. The last sentence asks for bare JSON, which her code can pass to `json.loads`.